Claude Opus 5.6 always thinks, and it rejects several settings that requests for older Opus models may carry. Messages API requests written for Claude Opus 4.6, 4.5 or 4.1 need their thinking budgets removed, along with the sampling parameters `temperature`, `top_p` and `top_k`. For Claude Opus 4.5 and 4.1 requests there is one more removal: prefill, meaning a prefilled assistant turn at the end of `messages`, which Claude Opus 5.6 also rejects.